To estimate what a retried refusal costs on the Claude API, take each billed attempt separately and apply the model prices of the model that ran it. There is no surcharge to add on top. Two different price sets can therefore apply to one request when the first model's attempt and the second model's attempt are both billed. These are the rates for server-side fallback, a beta feature that retries refused requests on another model at no extra charge.